The `/written-consent` skill in the corporate-legal plugin of Anthropic's claude-for-legal repository has a fallback for companies with no consents repository connected. It tells Claude to extract the format from the seed consents, the sample consents recorded in `~/.claude/plugins/config/claude-for-legal/corporate-legal/CLAUDE.md`. Claude is then to warn the user that no precedent search is available, so the draft follows house format without substantive precedent matching. The warning also suggests that the user check whether a prior consent of that action type exists to serve as a substantive starting point.